Not every end customer follows the default onboarding for Enterprise Frontier Safeguards (EFS) on Amazon Bedrock, where the platform creates a new user profile to identify them to Anthropic. One who was served earlier, has a profile and keeps it needs no new one, since that profile gets marked as eligible. One who purchases API access from the platform needs a setting on the profile: its access type must be `passthrough`.